Imagine Claude Haiku 4.5 has consumed 35,000 of its 200,000 context tokens when a tool call completes. The Claude API then hands the model a line giving usage against the total and the balance still free: `<system_warning>Token usage: 35000/200000; 165000 remaining</system_warning>`. Claude Sonnet 4.5, now retired on Anthropic-operated platforms, is the only other model that gets this message. It is the after-tool-call update of context awareness, which runs automatically with nothing to enable.